**Cleaning up headers in a claude.ai user-management script**

Someone maintaining a script for a Claude Enterprise (claude.ai) organization could remove one header line after August 19, 2026, or leave it in place with no change in how requests were accepted. The Admin API endpoints for custom roles, groups, invites, and members had come out of beta that day, which ended the header requirement that applied to group and custom-role requests. The line in question was `anthropic-beta: ce-user-management-2026-07-13`.